`traceparent` propagation is supported by OpenTelemetry API tracing on Claude Platform, the tracing form that is set up by adding a destination through the Admin API or the Console. Beyond `traceparent`, API tracing has its own delivery rules and limits. It also has delivery errors, which a developer operating a destination should expect to account for.